OpusClip is an AI video clipping platform that turns long-form content into short-form social video. More than 16 million creators and media companies use it, according to Anthropic's customer case study "OpusClip builds its GTM engine with Claude Code." That case study lists OpusClip's industry as software, its company size as startup, and its location as North America.